**Fifteen of every hundred tickets go up a support tier after Claude routes them. My boss says any escalation is a failure. Is it?**

A 15 percent figure meets the usual goal. Escalation rate measures how often tickets need to move to higher tiers of support, and the target to strive for is below 20 percent, not zero. Best-in-class systems reach 10 percent or less, so you have room to improve before matching them.

Your boss is right that the number matters for evaluating a Claude ticket router, since a lower escalation rate often indicates more accurate initial routing. The link holds often, though not always.